**Exposing an MCP server's tools to Claude with beta Go types**

Requests for the MCP Connector run on `client.Beta.Messages.New`, so their tools and messages use the beta types of the Anthropic Go SDK. The user's text is wrapped with `anthropic.NewBetaTextBlock` and then `anthropic.NewBetaUserMessage`. The tools slice is `[]anthropic.BetaToolUnionParam`, and the entry that brings in a declared server's tools is a `BetaMCPToolsetParam` set on `OfMCPToolset`.

```go
msg := anthropic.NewBetaUserMessage(anthropic.NewBetaTextBlock("List my open tickets"))
tools := []anthropic.BetaToolUnionParam{
    {OfMCPToolset: &anthropic.BetaMCPToolsetParam{MCPServerName: "my-server"}},
}
```